Two mobile developers, Ana and Kofi, have identically configured laptops. After both sign in to the organization, Ana keeps the company status line and pre-approved commands, while Kofi loses them. The difference is that Kofi runs an older Claude Code.

In versions before 2.1.337, these settings from the computer's managed settings stop applying when a developer signs in to an organization managed in the Enterprise Admin Console:

- `permissions.allow`
- the default permission mode
- `agent`
- `skillOverrides`
- `statusLine`
- `allowedMcpServers`, unless the computer also sets `allowManagedMcpServersOnly`

Updating to Claude Code 2.1.337 or later gives Kofi Ana's behavior. From that version, the default permission mode, `agent`, and `skillOverrides` persist, `permissions.allow` applies together with the console settings, and `statusLine` and `allowedMcpServers` apply unless the console sets them.